**Deployed with `serverCertSecret`, and I'm reading the steps that generate `ca.key` and load it into the cluster. Those apply to me?**

They don't. On a Claude Enterprise MCP tunnel, the "replace your own CA" steps are only for installs where you originally supplied a certificate authority (CA) together with its key: `caSecret` in Helm values, or `--ca-dir` on the Docker Compose `setup` service. An install with `serverCertSecret` has a separate procedure for replacing the CA of its server certificate.

The restriction exists because these steps put the CA key in the deployment. On Kubernetes, anyone who can read the namespace's Secrets can read that key, and on Docker Compose, anyone who can read `data/` can. Teams that do follow the procedure should create a CA for that tunnel only and keep the company CA out of the deployment.